A plugin that no longer loads or downloads by itself in Claude Code may be explained by version 2.1.349. If the plugin is in the user's own `enabledPlugins`, startup skips the download when the project alone declares the marketplace or when the project sets custom environment variables, and `claude plugin install` is the remedy. If it is an uninstalled plugin in a project's `enabledPlugins`, interactive sessions leave it unloaded once that project's `extraKnownMarketplaces` are set up, so it needs installing or a run of `/reload-plugins`.